**Q: Quickest way to spot people with no group before our custom roles migration? Claude Enterprise.**

Go to Organization settings > Members. From there you have two options:

- Use the Role and Group filters to identify members who aren't assigned to any group.
- Click "Export CSV" to download the full member list, which has role and group columns you can review.

Once you've found the unassigned members, add them to the appropriate groups before continuing. This check matters because custom roles in Claude Enterprise are assigned to groups, and anyone migrated to the "Custom" role without group or role coverage loses access to all governed features. Confirm as well that each group you add people to is assigned to a custom role.